Autoscaling the runners that execute cloud sessions in a Claude Code self-hosted environment (public beta, Team and Enterprise plans) can follow one of two signals. To scale on how full runners are, divide the runner's `active_sessions` by its `capacity`. To scale on how many sessions are waiting, give the HPA or KEDA scaler the orchestrator's `claude_code_self_hosted_orchestrator_pool_pending_sessions` and avoid `claude_code_self_hosted_orchestrator_queue_pending_sessions`. A disconnected orchestrator replica can hold an outdated value, so gate the query on `claude_code_self_hosted_orchestrator_connected == 1` for each instance before the scaler reads it.